Showing and removing a peer's video in a Zoom Video SDK web app comes down to one check on the event's `action` value. In the pattern from the Zoom plugin's framework-integrations guide, `action === 'Start'` makes the app run `const el = await stream.attachVideo(userId, VideoQuality.Video_360P)` and put the returned element on the page with `container.appendChild(el)`. For every other action, the app runs `await stream.detachVideo(userId)`. Both branches sit in the handler for the client's `peer-video-state-change` event.